A loop that updates five servers in parallel looks like a time saver to the operations lead at a car-rental agency. She has edited the settings files, confirmed the company-supplied certificate, and wants Claude talking to the vehicle availability service again.

The parallel loop doesn't fit the procedure. Her install is a Claude Enterprise MCP tunnel on Docker Compose with its own server certificate, and the last step in deploying a corrected domain or ID is to apply the change one host at a time. Only the hosts whose `.env` or token changed need it, so if three of the five were edited, she updates those three in sequence. On Kubernetes, the equivalent step is to apply the change in the cluster. A tool call afterwards tests the tunnel. For a research preview tunnel, this applies on release 3.0.0 or later only.